**gVisor performance overhead**

gVisor, which isolates a container by intercepting its system calls in userspace, adds overhead that depends on what the Claude Code or Agent SDK agent is doing:

| Workload | Overhead |
| - | - |
| CPU-bound computation | About 0% (no syscall interception) |
| Simple syscalls | About 2× slower |
| File I/O intensive | Up to 10-200× slower for heavy open/close patterns |

The additional isolation is often worth this overhead in multi-tenant environments or when the agent processes untrusted content.